The `for await (const event of stream)` loop is where a TypeScript client for Claude Managed Agents approves tool calls. On each tool-use event marked `'ask'`, it sends a `user.tool_confirmation` whose `result` comes from `approve()`. That function is the developer's own code and not part of the SDK. It asks a person or applies a rule, and it should deny when nobody is attending.

```ts
for await (const event of stream) {
  if (
    (event.type === 'agent.tool_use' || event.type === 'agent.mcp_tool_use' || event.type === 'agent.custom_tool_use') &&
    event.evaluated_permission === 'ask'
  ) {
    await client.beta.sessions.events.send(session.id, {
      events: [{
        type: 'user.tool_confirmation',
        tool_use_id: event.id,
        result: (await approve(event)) ? 'allow' : 'deny',
      }],
    })
  }
}
```